**Q: I'd like my agent sessions to keep a memory store while running in a self-hosted environment on Claude Platform on AWS. Possible? Anything else I should know?**

That combination isn't possible: on Claude Platform on AWS, sessions on self-hosted environments cannot attach memory stores. Self-hosted sandboxes are a beta feature, and two more differences apply on this platform.

Authentication is one. Console environment keys don't work there, so the worker signs in with IAM/SigV4 or an AWS-Console API key, plus `AnthropicSelfHostedEnvironmentAccess`.

The other is a missing endpoint for listing work:

```
GET /v1/environments/{id}/work
```

That list call is not supported on Claude Platform on AWS. The remaining work endpoints function, so only code that lists work needs to change.